# The Parameter Strategy Document

The Parameter Fixation Strategy skill is Skill 4 of scientific-problem-selection in Anthropic's bio-research plugin, published in the knowledge-work-plugins GitHub repository. It helps scientists decide which project parameters to fix and which to let float. Parameters are the choices that define a project, such as the system, question, tool or application. The skill's deliverable is a 2-page Parameter Strategy Document.

**Page 1: Current State and Analysis.** After a parameter inventory, this page gives a diagnostic summary that counts and lists the fixed parameters and assigns one of three ratings: Too Many (more than 2), Just Right (1–2), or Too Few (0, too broad). The summary also records the primary fixed parameter, meaning the one that matters most, along with the reason it is fixed, whether expertise, passion, resources or something else. Goldilocks test results follow, with yes-or-no answers for over-constrained and under-constrained indicators and a verdict.

**Page 2: Strategy and Contingencies.** Here the scientist names a single core fixed parameter to keep and writes down its rationale, their own advantage in it, and what it enables. The parameters that should float are listed, each with a way to explore alternatives. Under the heading "If Core Assumptions Fail," each failure scenario states which parameter to unfix and offers two alternative configurations.

The same page answers four strategic questions: how to prototype quickly, who on the team is good at what, what energizes the scientist, and what their competitive advantage is. It ends with a historical parallel, an example like Illumina where constraints drove innovation, broken into three parts: the constraint that seemed limiting, the innovation people made while working within it, and how the lesson applies to the scientist's own project.